Ingrid inherited an old school portal with hand-written database queries, comment boxes, teacher and student logins, and a long list of third-party packages. She wants to know which kinds of weakness an automated check would look for, and whether scanning locally differs from scanning pull requests.

In Claude Code, the `/security-review` command and the security review GitHub action check for the same common vulnerability patterns:

- SQL injection risks: potential vulnerabilities in database queries.
- Cross-site scripting (XSS): client-side script injection.
- Authentication and authorization flaws: issues with access control.
- Insecure data handling: problems with data validation and sanitization.
- Dependency vulnerabilities: known issues in third-party packages.

Ingrid can therefore choose by timing, using the command on demand in a session and the action for automatic review of pull requests. Neither replaces manual code review.